# How to start a Zoom meeting as host from a React Native app

Anthropic's knowledge-work-plugins repository on GitHub contains a partner-built Zoom plugin, a Claude plugin for planning, building and debugging Zoom integrations. Among its Meeting SDK examples for React Native is a short pattern for starting a meeting with the package `@zoom/meetingsdk-react-native`. These steps follow that pattern.

**1. Import the hook.** Bring `useZoom` in from the wrapper package:

```tsx
import { useZoom } from '@zoom/meetingsdk-react-native';
```

**2. Get the Zoom object.** Calling the hook gives you the instance on which meeting methods are called:

```tsx
const zoom = useZoom();
```

**3. Start the meeting.** Await `startMeeting` and pass it an object with three fields:

```tsx
await zoom.startMeeting({
  userName: 'host-name',
  meetingNumber: '123456789',
  zoomAccessToken: '<ZAK>',
});
```

All three strings are placeholders. Replace `'host-name'` with the host's name, `'123456789'` with the real meeting number, and `'<ZAK>'` with a real ZAK, which is the kind of token that the `zoomAccessToken` field takes.

**4. Make sure the token is present and current.** The plugin's example attaches two notes to this call, and both concern the third field. First, the React Native wrapper's validation requires `zoomAccessToken` when the app starts a meeting as host, so the field cannot be left out for a host start. Second, when the ZAK is missing or has expired, the call returns a native start failure code. A ZAK that was valid earlier can therefore still cause a failed start once it has expired.